Zero data retention is a data setting of a Claude Console organization, and it rules out submitting connectors in the Console. The restriction concerns sign-up from your connector, a beta feature through which Claude shows a dialog box with **Continue with Claude** to anyone eligible who adds the connector. Because the Console can't take the submission, an organization with zero data retention contacts Anthropic support instead.